**Our code lives on a GitHub server we host ourselves. Can we use Code Review for Claude Code, or is it github.com only?**

You can use it. Code Review, the Claude Code feature that analyzes GitHub pull requests and posts findings as inline comments, supports repositories on self-hosted GitHub Enterprise Server (GHES). Setup runs through a separate flow, so don't follow the github.com steps. Use the Claude Code with GitHub Enterprise Server setup guide instead.

Your GHES hostname must resolve to a publicly routable IP address, since Code Review connects over the internet. The usual eligibility rules also apply: Code Review is available on Team and Enterprise plans, and organizations with zero data retention enabled can't use it.